**Q: So with "Let Claude approve when Code Review passes" enforced, no pull request needs a second human anymore?**

Some still do. Once you enforce that Claude Approvals starter policy, a GitHub pull request that passes Claude's review usually needs only its author. There are two limits on that.

Changes under `.claude/` are the exception: they take two people even when the review passes, and that folder includes the policy file `.claude/approvals.yml`. Other pull requests, meaning those that haven't passed Claude's review, usually need one person besides the author.

All of this applies only after enforcement. The starter policy begins in observe mode, where the **Claude Approvals** check shows what the policy would decide and normally counts as passing.